**Claude Code managed settings through the Admin API in Ruby**

Administrators who want to reach Claude Code managed settings from Ruby code do so through the Admin API, which gained them on 2026-11-19. Plugin methods in the Admin API received an error called `sandbox_egress_restricted` on that date as well. Both changes shipped in version 2.11.0 of the Anthropic Ruby SDK (anthropic-sdk-ruby).